**Is `end_turn` still the right exit condition for my agent loop?**

*I've always broken out of my tool loop when `stop_reason` is `end_turn`. After I started answering slow calls with `status: "running"`, some results never reach Claude.*

That exit condition is the cause. With async tools on the Claude Messages API, Claude can end its turn while a call is still running, and a loop that quits there never sends that call's result. Keep the loop going until no call is running. The API doesn't report which calls are running, so your application has to track them itself. On `end_turn`, check your own record: if any call is still open, wait for its result and send it.